Cosmos by Harness is a software factory platform whose agents are powered by Claude. The Claude Marketplace listing for the product names three things in which those agents are grounded, all belonging to the customer: the codebase, the tickets and the software delivery knowledge. In the listing's words, "Claude powers the agents, grounded in your own codebase, tickets, and software delivery knowledge."